You've authenticated in the browser, but the redirect ends in a connection error. The OAuth sign-in to your Model Context Protocol (MCP) server can still be completed: Claude Code shows a URL prompt, and you paste in the entire callback URL from the address bar. An earlier snag, where no browser opens on its own, is solved by copying the URL Claude Code provides and opening it manually. Both workarounds apply to sign-ins begun from `/mcp`.